**I set `"version": "latest"` in my manifest. Upload succeeded, but `manifest_version` is null. Bug?**

That is the defined behavior. The Claude Enterprise Plugins API never rejects an upload over its `version`. It derives `manifest_version` by dropping one leading `v` or `V`, so `"v1.4.0"` becomes `"1.4.0"`. The result is `null` in these cases:

- The remainder doesn't begin with a digit, which is what happened with `"latest"`.
- There are more than 64 characters.
- Characters appear other than ASCII letters, digits, `.`, `+`, and `-`.
- The `version` was not recorded for that plugin version.

Because `manifest_version` is not unique either, two versions can show the same string. Use the `pluginver_`-prefixed version ID to identify one.